**How can I see my status line script's actual error messages on a Mac or Linux machine? Claude Desktop's log doesn't include them.**

Run the program yourself in a new terminal window, using the working directory and `PATH` that Claude Desktop on third-party (3P) uses. The `sessionStatusLine` entries in `main.log` omit the program's output, so this is the way to read it:

```bash
cd /
echo '{"session_id":"test","cost":{"total_cost_usd":1.24}}' | env -i HOME="$HOME" PATH=/usr/bin:/bin:/usr/sbin:/sbin /opt/example/bin/status-line
echo "exit code: $?"
```

Replace `/opt/example/bin/status-line` with your program's path. The `echo` supplies a line of test session JSON as input, and the last command prints the exit code. Anything other than 0 hides the status line, and 127 means a command the script runs wasn't found.